Architects at a small firm ask an assistant, built on `claude-fable-5-1`, to fetch spec sheets from building-material manufacturers. The developer needs Claude to learn that a file arrived or failed, and wonders whether those details can be passed along without concern.

In the browser use tool (`browser_toolset_20260801`), download events belong in `state_changes`, the side-effects field of the `browser_state` block that the application attaches to a browser tool result. The API converts download entries into text, and that text is what Claude reads.

Three fields of a download entry, `url`, `path`, and `error`, end up in the rendered text. The API quotes and escapes them just as it does tab titles, which have their double quotes and backslashes escaped. Escaping doesn't make the wording trustworthy: the firm's code should handle all three values as untrusted content.